# Case study: one key, two hosts in a Managed Agents vault

A developer using Claude Managed Agents has one API key that works on two hosts of an illustrative vendor. `api.example.com` reads the key from a request header, and `upload.example.com` reads it from a form field. The key is to be stored as an `environment_variable` credential, which shows the sandbox a placeholder and inserts the real value at egress. Self-hosted sandboxes do not support this type.

The first draft of `auth` contains this host policy and no `injection_location`:

```json
"networking": {
  "type": "limited",
  "allowed_hosts": ["api.example.com", "upload.example.com"]
}
```

The `limited` type is the strongly recommended choice, because the key can then never be sent to an unauthorized host. The alternative, `{"type": "unrestricted"}`, is for domains that cannot be enumerated in advance, and these two are known.

After creating the credential through the API, the developer reads the response. It always reports both `injection_location` fields with their resolved values, and here `header` and `body` are both `true`. Omitting the field on an API create enables both locations.

The developer wants body substitution for the upload host alone, which this credential cannot express. `allowed_hosts` scopes the hosts, `injection_location` scopes the parts of the request, and the two are independent. Enabling the body enables it for every listed host.

That breadth matters because request bodies are often assembled from content the agent is working with, which makes them the broader exposure surface. If the agent does not need uploads, the developer can drop the second host and create the credential with:

```json
"injection_location": { "header": true }
```

In a supplied object, omitted fields default to `false`, so the response then shows `header: true` and `body: false`.